**We haven't settled on the Anthropic-run or Google-run Claude offering on Google Cloud. What stays the same whichever we choose?**

Four things are common to Claude Models on Google Cloud (Anthropic managed) and Claude Models on Google Cloud (Google managed):

- **Credentials:** both accept Google Cloud credentials, Application Default Credentials among them. Access is still granted per offering, through that offering's own IAM roles.
- **Billing:** charges land on your Google Cloud bill.
- **SDK:** you use the Anthropic SDK for your language, with a different client for each offering.
- **Model IDs:** Claude 4.6 and later models keep their Claude API IDs on both.

The model ID point has a limit. For models earlier than Claude 4.6, the Google managed offering puts `@` before the snapshot date, as in `claude-haiku-4-5@20251001`.